The road trip planner quickstart (anthropics/claude-quickstarts) renders the exchange between its planner and Plan reviewer agents in two places, both fed by the same events. The chat shows two chips: "to Plan reviewer" for the outgoing draft and "from Plan reviewer" for the returning critique. The rail shows `session.thread_created`, then both `agent.thread_message_*` events with their full text, then the thread's status events as it goes idle. The planner, configured on `claude-sonnet-5`, ends its final reply with a "Reviewer flagged" line when the critique raised something it could not verify from the APIs.